**Questions and answers: `parentSettingsBehavior` and `policyHelper` in Claude Code**

*What problem does each key solve?*
`parentSettingsBehavior` settles whether managed settings from an embedding host process, such as an IDE extension or the Agent SDK, apply when an administrator has also deployed a managed tier. `policyHelper` replaces a static policy with a computed one. It names an executable that the administrator deploys, which can base policy on identity, device posture or a remote service.

*Can a developer set either key in `~/.claude/settings.json`?*
No. Both keys have Managed scope, which means settings that the organization deploys.

*Where does Claude Code look for them?*
For `parentSettingsBehavior`, it uses the admin source that it selects by rank. For `policyHelper`, it uses the managed source that it would select under `"first-wins"`, and the helper runs only if that source is the managed settings file, the Windows HKLM registry or the macOS plist.

*When does the helper run?*
It runs at startup, before Claude Code accepts the first prompt, and the settings it emits become the session's managed settings.

*An Agent SDK application supplies managed settings on a machine with no admin policy. Does `parentSettingsBehavior` matter?*
It has no effect in that case. The application's settings are the only managed tier and they apply, though they are still filtered.

*What if `policyHelper` is written incorrectly?*
An invalid value, such as a plain path string in place of the object or a `timeoutMs` lower than `1000`, is reported as a dropped entry. The session starts on the remaining managed settings with no helper.